Request-signing pieces have no place in a direct HTTP call to Claude in Amazon Bedrock that authenticates with a bearer token (an Amazon Bedrock API key). Examples to drop include cURL's `-u` and `--aws-sigv4` options and the `x-amz-security-token` header. The token travels in a header instead, for instance:

```http
x-api-key: <token>
```

The `bedrock-mantle` endpoint also accepts it as `Authorization: Bearer <token>`.